A review bot flags an SDK pull request and suggests confirming a value's type at run time "for robustness". The author checks the CLAUDE.md file in Anthropic's anthropic-sdk-rust repository, whose rule is "Parse, don't validate." A runtime type check belongs only where the code can't go on without knowing the type, such as an error code that must be a string to dispatch on. The PR description must name the real input that reaches the check and whether the rest of the SDK checks the same value. Being more idiomatic or more robust isn't a reason, and neither is a bot's finding.

Four cases are exempt: a `null` check on an optional value, a value that decides a security or permission question, a tool runner parsing a model's tool input into the tool's declared type, and reading into an error body that may not be an object, where that read would otherwise throw.